An observability engineer named Tomasz collects telemetry from his company's Claude Code installs. When several multi-agent jobs overlap, their records interleave in his dashboard, and he has been guessing from timestamps which records belong to the same job.

Two OpenTelemetry (OTel) attributes remove the guessing. Claude Code 2.1.202 (July 6, 2026) added them to the telemetry emitted by workflow-spawned agents, meaning agents that a workflow started:

```
workflow.run_id
workflow.name
```

Their stated purpose was to let a workflow run's activity be reconstructed from OTel data. Tomasz can group records by `workflow.run_id` to gather one run, and read `workflow.name` to see which workflow it was. The attributes were added for workflow-spawned agents, so those are the records in which he should look for them. Running `claude --version` shows whether a machine has reached 2.1.202.